**I divided the rounded dollar costs for Claude Opus 5.5 at different effort levels and my ratios look slightly off from Anthropic's. What are the real numbers?**

Anthropic computed its ratios from unrounded costs, so dividing rounded dollar amounts may not reproduce them exactly. Effort is the setting that trades cost for intelligence on a request, and the comparison uses `high` as the reference point on Anthropic's SWE-bench Pro coding subset.

At `medium`, which is the default for Claude Opus 5.5, the score was about 2.5 points lower than at `high`, for about 70% of the cost per task. At `low`, Claude Opus 5.5 scored about 8 points lower for about a third of the cost. Each of the three settings averages two runs from September 19 to 20, 2026.